**A first launch that stops on a missing variable**

A developer wants to try an agent that drafts quiz questions for a language-learning app. He starts self-hosted Claude Managed Agents for the first time, and `docker compose up` stops with this message:

```text
required variable CMA_PG_USER is missing a value
```

The right fix depends on whether the Docker Compose stack is new or being upgraded. His install is new, so he adds one line to the `.env` file that holds the stack's variables:

```text
CMA_PG_USER=cma_server
```

Then he starts the stack again:

```bash
docker compose up --build -d
```

Someone who sees the same message while upgrading an existing stack shouldn't add that line. Upgrades have their own fix for a missing `CMA_PG_USER`, and that fix is the one to follow in place of this edit.